Twelve months, or the operating cycle if longer, is the window that makes an asset or liability current: it must be expected to be realized, consumed or settled in that time. A balance sheet separates such items from non-current ones, and standard US practice lists assets by liquidity, starting with the most liquid. These rules are given under ASC 210 / IAS 1 in the financial-statements skill, which Anthropic includes in the finance plugin of anthropics/knowledge-work-plugins.